# Deciding Whether to Ship an MCP Server as an MCPB

An MCPB is a local MCP server packaged together with its runtime. The person installing it handles a single file, and the server then runs even if Node, Python or any other toolchain is missing from their computer. The build-mcpb skill in Anthropic's mcp-server-dev plugin describes MCPB as the sanctioned way to distribute local MCP servers. Three questions help decide whether a given server belongs in one.

**1. Does the server have to run on the user's machine?**
The skill recommends MCPB when the answer is yes. Its examples are reading local files, driving a desktop app, talking to localhost services and calling OS-level APIs. A server that only hits cloud APIs almost certainly belongs on remote HTTP, which the companion build-mcp-server skill covers. The skill's own wording is: "Don't pay the MCPB packaging tax for something that could be a URL."

**2. Is a directory listing the goal?**
According to the skill, MCPB is the secondary distribution path. For directory listing, Anthropic recommends remote MCP servers, and the skill links to https://claude.com/docs/connectors/building/what-to-build on that point.

**3. Who will write the sandboxing?**
With MCPB, the developer does all of it. The manifest provides no sandbox, and the server process has the user's full privileges. The skill tells developers to validate paths, refuse to escape the configured root directory and allowlist spawned processes, with details in its `references/local-security.md`.

A tool that lists and reads documents on the user's disk meets the first condition and suits MCPB, with the sandboxing work left to its author. A tool whose only job is calling a cloud API does not meet it and points toward a remote HTTP server.